**Q: MVB Bank's 87,000 hours saved: is that all from Claude?**

Not every worker behind that figure runs on Claude. According to Anthropic's case study on MVB Bank, the 87,000 annualized hours were saved across 37 "digital workers," the bank's name for the reusable automations it built to take on routine manual work. Of those 37, 30 are built on Claude. The 87,000 figure is the total for all 37, expressed as hours saved per year. Anthropic's case study says those hours go back to MVB employees, who spend them on more complex work and on the customers they serve.